**Async tools: four requirements**

Async tools in Claude Managed Agents (beta) let an agent work and reply while its tool calls run. The feature depends on four things being in place:

1. A configured agent running a model that supports async tools.
2. A supported model on every predefined agent that this agent lists for subagents or workflows.
3. An agent environment.
4. The latest version of the SDK or the CLI.

The second item means that checking the main agent's model alone isn't enough.